A property-management assistant has a function named `lookup` with no explanation attached. Its developer wants Claude to use it for rent balances and leave it alone for general chat, and so far his only approach has been to add reminders to each user message.

The place to work on this is the tool definition. Defining tools for Claude involves three things: specifying the tool schema, which describes the inputs; writing an effective description of the tool; and controlling when Claude calls the tool. He should spell out the inputs, such as a unit number, describe what the function returns, and decide when it should be called.

With the Python SDK's tool runner, which is in beta on every model, he defines the tool with the `@beta_tool` decorator, type hints and a docstring. The async client uses `@beta_async_tool` with `async def` instead.